**Why isn't my repo in the sandbox?**

*I started a session on self-hosted Claude Managed Agents with a repository, and the agent can't find it. We recently switched to a sandbox image that we build ourselves, in case that's relevant.*

Begin with the session's events. A failed clone emits a `session.error` event that names the cause, so look for one and fix what it reports.

If no such error appears, your custom image is the next thing to inspect. The script `cma-with-repositories` is what clones the session's repositories. Make sure that your image runs it, and that it runs before the worker, which is the process that executes tools such as `bash`.